A classic-car restoration app lets hobbyists talk through a rebuild with Claude for months, bolt by bolt. Its developer has written a nightly job that shortens old turns into a paragraph of notes, and the job keeps needing repairs.

The Claude API can do this work itself through compaction, a beta feature for long conversations whose context grows large. When input tokens reach the compaction trigger (150K by default), the server automatically summarizes earlier context. The response then contains a `compaction` block, and the app is required to send that block back on subsequent requests. In the TypeScript SDK, that means storing the complete content array:

```typescript
messages.push({ role: "assistant", content: response.content });
```

Compaction works on Fable / Mythos 5/5.1/5.2, Opus 4.6+ and Sonnet 4.6+. It is enabled in `client.beta.messages.create` with `betas: ["compact-2026-01-12"]` and `context_management: { edits: [{ type: "compact_20260112" }] }`.